To find the question that unexpected data actually answers, Anthropic's Bio-Research plugin lays out seven steps: (1) what was asked, (2) what was actually found, (3) the mismatch between them, (4) the solid findings, (5) three candidate questions the findings could answer, (6) an assessment of the most interesting one, and (7) a new framing for the paper or project. Together they form the framework for Answer Seeking Question, Strategy 3 of the Problem Inversion Strategies reference.